**Keeping hooks, memory and `CLAUDE.md` out of an automated run**

By default, a non-interactive Claude Code run discovers and loads the same things an interactive session would, including anything configured in the working directory or `~/.claude`. A CI job or script that should start without your hooks, your auto memory, or `CLAUDE.md` needs one extra flag on its `claude -p` command: `--bare`. Settings files and the permission rules in them continue to be read even with the flag set.

```bash
claude -p "What does the auth module do?" --bare
```